**If I add the Steadybit connector to Claude, does Claude get admin-level visibility into the whole Steadybit tenant?**

The connector grants nothing beyond what you already have. The Steadybit connector acts as you, and everything Claude sees through it is scoped to your own permissions. Three limits apply: Claude is confined to your teams, to the environments that belong to those teams, and to the chaos actions those teams may run. An environment belonging only to a team you aren't on therefore falls outside what Claude can reach, and so does an action your teams aren't allowed to use.